**Walkthrough: an Above-tier math worksheet from top to bottom**

Suppose Claude, following Anthropic's `k12-lesson-differentiation` skill, is assembling the Group C (Above) worksheet for a math lesson. The skill's outline sets the order of the page, and `from_shared` blocks pull in content held in common by all three tiers.

The page starts with the title, which gives the group and the lesson title, and then the name and date lines. The Vocabulary section follows, together with the sentence supports:

```markdown
## Vocabulary
[`from_shared: vocabulary`]

**You can use these sentence supports:**
- "I know ____ and ____. The part I don't know is ____."
- "My strategy was ______ because ______."
```

For the glossary Claude supplies only the `from_shared: vocabulary` block. Formatting the pairs of terms and meanings is the renderer's job, and the skill forbids typing a table of pipe characters into a `text` field.

Next come the problems. After them, because this is the Above sheet, a tier-only add-on such as the "Go further" extension is printed as a separate section under its own heading.

Two sections finish the worksheet, in this order:

```markdown
## If you finish early
[`from_shared: anchor_activity`]

## Reflect
[`from_shared: reflect_prompt`]
```

Neither of these is tailored to Group C. A student in Group A or Group B gets the identical early-finisher block and the identical Reflect question.